**`auth: { google: {} }` for Claude apps gateway telemetry**

`auth: { google: {} }` is an option for `telemetry.forward_to` destinations in the Claude apps gateway, added in Claude Code 2.1.284. A destination that uses it can export telemetry straight to Google Cloud's OTLP (OpenTelemetry Protocol) endpoint. The credentials used for the export are the gateway's own Google Cloud credentials. The option is written this way:

```
auth: { google: {} }
```